A run of a Cowork scheduled task in the cloud either starts a new remote session or continues an existing one. Continuing leaves two fields in the Compliance API record (Claude Enterprise only) as they were. `created_at` remains the moment when the session began, not the time of the run. `scheduled_task_id`, the ID of the task whose run started the session, is not changed by the later run.